A ferry operator's developer connects over SSH to a bare Linux box that should ask Claude to reword delay announcements. On his own laptop he signed in through a web page, but this machine has no browser, and he wonders whether terminal access to the Claude API is possible there at all.

It is. The `ant` CLI's usual sign-in, `ant auth login`, opens a browser-based OAuth flow against the Claude Console, but that is one method among several. The CLI also supports signing in on a host without a browser. Its other authentication options include Workload Identity Federation, an API key, and Google Cloud credentials for Claude Models on Google Cloud (Anthropic managed). For the announcement box, he can use the sign-in for browserless hosts or authenticate with one of those alternatives, such as an API key. The Google Cloud credentials are the option tied to Claude Models on Google Cloud (Anthropic managed).